When an Etsy seller wants a shop section or a list of listings translated, the job involves several listings going into a single language. The Claude marketplace plugin Translate Listings for Etsy has a skill for this that keeps the same words across all of the listings and sends each one only after it has been approved. That skill is `translate-many-listings`.